# Review comments on a team's Claude Code onboarding note

A teammate proposed this text for new hires:

```
1. Claude Code always asks before it edits or runs anything.
2. Remind Claude to lint after each edit.
3. Skills only run when you type their name.
4. /simplify is a report-only review; install it first.
```

**Line 1: incorrect.** New terminal and VS Code sessions start in auto mode by default. In that mode Claude works without routine prompts, and a classifier checks actions such as shell commands and network requests. The behavior described is closer to manual mode, and even there Claude asks before most actions that edit files, run commands or reach the network. Please mention that permissions can be adjusted per project with `/permissions` or in settings.

**Line 2: use a hook.** A hook is a shell command that runs automatically at a defined point in Claude's lifecycle, and "after an edit" is one such point, along with session start and the moment before a tool runs. Linting is a common use, as are auto-formatting and blocking unsafe commands. New hires can view the hook configuration for tool events with `/hooks`.

**Line 3: incomplete.** A skill packages instructions and helper files that teach Claude a specific workflow, such as generating a PDF report, scaffolding a component or following a deploy runbook. Typing `/` and the name invokes one like a built-in command, but skills can also load automatically when relevant. Point readers to `/skills`, which lists those available in the session.

**Line 4: wrong on both counts.** `/simplify` is a bundled skill that ships with every install. After reviewing recently changed files for reuse, quality and efficiency issues, it applies fixes.